Materiality is step 5 of the `/matter-intake` skill in the litigation-legal plugin (anthropics/claude-for-legal). It classifies a new matter against the house thresholds in the plugin's CLAUDE.md config file, using one of four values:

```
reserved | disclosed | monitored | none
```

Two of the values call for more detail. For `reserved`, the intake records the reserve amount and whether finance has been notified. For `disclosed`, it records the filing and the footnote location.